`refusal` is the Messages API `stop_reason` value meaning that Claude declined to answer. The Python "Build an MCP client" tutorial (MCP Python SDK 2.4.0 or higher, model `claude-haiku-5-5`) handles it in `process_query` by telling the user that the model declined and by deleting the refused query from the conversation history, so a follow-up doesn't send it again. `history_length` is the length of `self.messages` recorded before the query was appended.

```python
if response.stop_reason == "refusal":
    del self.messages[history_length:]
    final_text.append("[The model declined to answer; the query is not kept in history]")
    break
```